**Q: My agent on the Claude API gets slower to respond as the session goes on, even though most of the old file contents are irrelevant by then. Why?**

Prefill latency, the time spent processing the input context, scales with context length. Each turn of your agent pays to process the full context, no matter how much of it is still useful. A file that the agent read and took notes on many turns ago still counts while it sits in the window. In the Claude Cookbook's baseline research run (March 20, 2026), the final context reached 335,279 tokens, about 96.3% of it file-read results. Compaction, tool-result clearing and memory keep the working set smaller, which leaves less to process per turn.